**Welcome note for a new teammate on macOS**

Hi Ren,

Your laptop needs `ant`, the command-line tool we use to call the Claude API. It can be installed in three ways: a curl script for macOS, Linux and WSL, Homebrew on macOS, or a source build through `go install`. You already have Homebrew, so take that route and then ask for the version to confirm that it worked:

```bash
brew install anthropics/tap/ant
ant --version
```

Next comes signing in:

```bash
ant auth login
```

A browser opens for an OAuth flow against the Claude Console. The credentials that result are stored on your machine, and `ant` uses them when it calls the API. If you later work on a host that has no browser, the CLI has other authentication options for that case.

Once you are installed and signed in, try the Messages API:

```bash
ant messages create \
  --model claude-opus-5-6 \
  --max-tokens 1024 \
  --message '{role: user, content: "Hello, Claude"}'
```

The `--message` flag carries the role and the content of what you send. Expect more than the reply text on screen, because `ant` prints the whole response object: `id`, `model`, `type`, `role`, `content`, `stop_reason` and `usage` are all there, and the reply itself sits inside `content`.

You mentioned that you use fish. This line writes the shell completion script for it:

```bash
ant @completion fish > ~/.config/fish/completions/ant.fish
```

On machines where you use bash, the equivalent is:

```bash
ant @completion bash > /etc/bash_completion.d/ant
```

See you Monday,
Imani